**How far an oversized image shrinks**

An image that is too big for a Claude model is reduced only as much as needed: the Claude API picks the biggest dimensions with the same proportions that pass two tests. The first test is the long-edge cap. The second divides width and height by 28, rounds each result up and multiplies them, which gives the image's visual tokens. A 1280x720 frame yields 46 × 26 = 1196, so it passes on the standard tier (models other than Claude 4.7 and later), where the caps are 1568 px and 1568 tokens.